**Does a retired Access Transparency signing key disappear from Anthropic's fingerprint table? And when does its successor first show up?**

Retired keys remain in the published key fingerprints table, listed with their service dates. The table is where Anthropic records, outside the API, the fingerprint of every key that signs checkpoints for the Access Transparency transparency log (beta). A checkpoint is the signed statement that commits to all entries so far.

A planned new key is announced in that table at least 30 days before it signs its first checkpoint. In a planned rotation, where the new key takes over from the one it replaces, the `log_keys` array from `GET /v1/compliance/transparency_log/keys` also lists the new key during that time. Earlier keys stay in `log_keys` too, so a checkpoint saved before the rotation keeps verifying.